No active certificate, or a session opened in a different workspace: these are the two reasons an existing MCP tunnel on Claude Platform (research preview) cannot be selected for an agent. For the first, register a CA certificate so that the tunnel has one or more active certificates. For the second, open the session in the workspace that the tunnel was created in. The list that applies both rules is the agent MCP server picker.